# Triage table: which `coordinator` agents to move, and how

A team holds four Claude Managed Agents (beta) agents of the `coordinator` type. That type lets an agent delegate to listed subagents and consult an advisor model. It doesn't let the agent start workflow runs (background programs that run many agents) or define its own subagents; `multiagent_20261001` adds both. The API accepts either type, so moving is a per-agent choice.

| Agent | Situation | Action |
| --- | --- | --- |
| Researcher | Listed subagents and an advisor; should gain workflow runs | Move, resending the list and the advisor |
| Reviewer | Listed subagents; must use only those | Stay, or move with `workflows` and `subagents.inline_agents` disabled |
| Planner | Advisor, no subagents | Move with `subagents` set to `{"type": "disabled"}` |
| Indexer | Runs on Amazon Bedrock | Stay; Bedrock takes only `coordinator` and has no advisor models |

The Researcher's move is one agent update carrying the complete block, with its agent entry copied as is:

```json
{
  "multiagent": {
    "type": "multiagent_20261001",
    "subagents": {
      "type": "enabled",
      "predefined_agents": [
        { "type": "agent", "id": "agent_01HqR2k7vXbZ9mNpL3wYcT" }
      ]
    },
    "advisor": { "type": "enabled", "model": "claude-opus-5-6" }
  }
}
```

This block omits `workflows` and `subagents.inline_agents`, so the Researcher gains both abilities. For the Reviewer, set each of them to `{"type": "disabled"}` in the migration update itself, and leave out `advisor` since it has none.

The Planner has a trap. Disabling only `subagents.inline_agents` looks like enough, but with no agents listed the request fails with a 400 error. Disabling `subagents` keeps delegation off; add `"workflows": {"type": "disabled"}` if runs should stay off as well.